**We like to be explicit in shared links, so I was going to add showSpam=false to my TRES ledger URL. Any problem with that?**

The `tres-ledger-link` skill in the TRES Finance plugin for Claude Code says never to emit `=false` on a boolean filter, because `false` is already the default. A boolean appears in the URL only when it is `true`. Seven filters follow this rule: `showSpam`, `missingFiat`, `failedTransactions`, `nonTaxableType`, `missingCostBasis`, `internalTransactions` and `ignoreFee`. To keep one of them off, leave it out of the link entirely. Turning two of them on looks like this:

```
?showSpam=true&missingFiat=true
```